Delivering a fully managed, stateful agent takes several pieces: a definition of the agent, a way to launch runs, a sandbox to run in, tools to call (some custom ones on the developer's back end), links to outside services, recall across runs, a check for completion, and delegation between agents. These needs map in order to agents, sessions, environments, tools, MCP, memory, outcomes and multi-agent coordination, the building blocks of Claude Managed Agents.